**Design note: interpreting responses from Remove RBAC Group Member**

This note covers response handling for an internal tool that removes Users from RBAC (role-based access control) Groups through the Claude API's Remove RBAC Group Member endpoint. The tool serves a Claude Enterprise organization, since the RBAC Groups API exists for those organizations only. It skips groups provisioned by an identity provider (source type `"scim"`), whose membership the API cannot modify.

**Success.** An HTTP 200 response carries a `DeletedRBACGroupMember` object:

```json
{
  "rbac_group_id": "rbac_group_012rppKaSVsmTo6NqRDXQXNF",
  "type": "rbac_group_member_deleted",
  "user_id": "user_01WxYzAbCdEfGhJkMnPqRsTu"
}
```

The tool models this object with three fields. `rbac_group_id` and `user_id` are strings. `type` can be treated as a constant, because the deleted object type for an RBAC Group Member is always `"rbac_group_member_deleted"`.

**Endpoint-specific failures.** The tool reads `error.details.error_code` from the response body and recognizes three values. HTTP 400 comes with either `rbac_group_grants_owner_access` or `rbac_group_owner_access_unconfirmed`. HTTP 403 comes with `sandbox_egress_restricted`. Branching on the code string is preferred to branching on the status, because a 400 status does not distinguish the first two.

**Everything else.** The endpoint can also return the Claude API's general HTTP errors, as any method can. The handler therefore has a fallback branch for failures that match none of the three codes, and that branch shows the status and the body to the person running the tool.